**`--agent-proxy-url` with a proxy-authorization flag**

`--agent-proxy-url` sets a self-hosted Agent Proxy URL on the Claude Code self-hosted runner, and it can't be combined with `--proxy-authorization-command` or `--proxy-authorization-file` (v2.1.238 or later). If it, or its environment variable, is set along with either flag, the runner refuses to start. Behind an Agent Proxy, remove the proxy-authorization flag and give the runner a direct path to the Agent Proxy. Self-hosted environments are in public beta on Team and Enterprise plans.